# A conversation before a Claude Fable 5.2 upgrade

**Developer:** I'd like to know the damage before anything gets edited. Can Claude tell me?

**Lead:** Yes. The `/claude-api` command has a form for that:

```text
/claude-api list what breaks moving to claude-fable-5-2. Don’t edit code.
```

Once we're ready for actual changes, the command is `/claude-api migrate this project to claude-fable-5-2`.

**Developer:** Our product-catalog job sets `output_config.format` to get JSON back, and one tool has `strict: true`. Does the model change affect those?

**Lead:** It depends on the organization that sends the request. Both settings are structured outputs: one is JSON outputs and the other is strict tool use. If the organization uses customer-managed encryption keys, or CMEK, structured outputs aren't available for Claude Fable 5.2 or Claude Mythos 5.2. Claude Fable 5.1 has the same restriction. In a CMEK organization, you take both settings out and validate what the model returns in your own code.

**Developer:** We also have a Claude Managed Agents agent. Is that one line to change?

**Lead:** Not if it has an advisor. The advisor has its own `model` value, and an executor on Claude Fable 5.2 needs a Claude Fable 5.2 or Claude Mythos 5.2 advisor. Set it to `claude-fable-5-2` or `claude-mythos-5-2` at the time you change the agent's model. If the agent's `model` object has `speed: "fast"`, remove that too.

**Developer:** Should I follow the Messages API migration guide for the agent?

**Lead:** No. That guide is for Messages API code, and Managed Agents has its own steps for moving an agent to a new model.